**Q: My team already has a pile of technical specs and research data on our drug candidate. Is there a way to hand all of that to the clinical-trial-protocol-skill so it isn't working from a one-line description?**

There is. Anthropic's clinical-trial-protocol-skill supports rich initial context: you can provide substantial documentation, technical specifications or research data when you initialize the intervention in Step 0, the step that collects device or drug information. The skill preserves this material in `intervention_metadata.json`, a file in its `waypoints/` directory, under the `initial_context` field. Later steps of the workflow reference that context for more informed protocol development, so what you supply at the start is available when the skill goes on to research similar trials and write the protocol sections.